One shared copy of `rxjs` is what the copilot-kit-ag-ui quickstart (Claude Managed Agents with CopilotKit) depends on, because the AG-UI client and the CopilotKit runtime exchange RxJS observables. An `overrides` pin in `package.json` enforces the single version, and a reinstall from the workspace root restores it when duplicates have appeared. The symptom that calls for this reinstall is an `instanceof` error mentioning Observable.